Automatic model fallback in Claude Code re-runs a request that a model's safeguards flag, and it applies during a Claude Security plugin vulnerability scan. There is an exception on three providers. With Amazon Bedrock, Google Cloud's Agent Platform, and Microsoft Foundry, the flagged request can end with a refusal message instead of being re-run. Which outcome you get depends on how your deployment is set up.